Darnell, a high school history teacher, starts planning a unit with Claude on his phone during lunch and wants to finish it on his home computer that evening. He is unsure what will follow him from one device to the other.

Claude conversations, projects, memory, and preferences sync across all of a user's devices when that user is signed in. This spans phone, desktop, and the web, so a thought started in one place can be finished in another. Darnell's step is to be signed in on each device he uses.

There is one exception. In Claude Cowork, local sessions stay on-device. If Darnell runs a local Cowork session on his home computer, it remains on that computer, while his lunchtime conversation syncs.